**Localhost values for `url` in `.claude/launch.json`**

A localhost `url` in the preview configuration of the Claude Desktop Code tab opens directly, exactly like the default port address. Four forms count as localhost: `localhost`, any `*.localhost` subdomain, `127.0.0.1`, and `::1`. For security, such a value must be the server's origin alone, with no path or query, and its port must match the entry's port. Breaking either rule is reported as a configuration error, which names the url and shows the fix. A valid pair looks like this:

```json
"port": 8443,
"url": "https://localhost:8443"
```